The JSON schema restriction on protected health information (PHI) in the Claude API applies to structured outputs and to tools with `strict: true`. It names four places where PHI must not appear: schema property names, `enum` values, `const` values, and `pattern` regular expressions. Information specific to a patient should appear only in message content, meaning prompts and Claude's responses, because HIPAA safeguards protect it there in a HIPAA-enabled organization.